While tracing a failed turn in a payroll-setup agent on `claude-opus-4-6`, an engineer wants each log line to say which earlier reply the next request builds on. The current code copies an identifier out of every response into its own variable.

The agent uses a message thread, a beta feature (header `message-threads-2026-08-12`). Each continue request sends only new messages plus the `id` of the previous response, and each `id` can be continued once. The SDK helper tracks that value and exposes it:

- Python and Ruby: `thread.previous_message_id`
- TypeScript: `thread.previousMessageId`
- C#: `thread.PreviousMessageID`
- Go: `thread.PreviousMessageID()`
- Java: `thread.previousMessageId()`
- PHP: `$thread->previousMessageId()`

Reading it just before a turn gives the response `id` that the turn continues from, so the engineer can log it and delete the hand-kept variable.